**Pre-approved tools are limited beside a dependency install**

**Pre-approved tools are limited beside a dependency install** is a blocking finding from Claude plugin directory validation. It concerns plugins that pin npm packages with a lockfile, a form available to organizations with Verified status. In such a plugin, `allowed-tools` in skills and commands must be limited to Read, Grep, Glob, and LS, and naming any other tool there triggers the block.